**`sandbox.network.strictAllowlist`**

`sandbox.network.strictAllowlist` is a Claude Code setting added in version 2.1.219. It applies to sandboxed commands, the commands that Claude Code runs inside its sandbox, and it denies any host that is not on the allowlist. The denial happens without prompting, so the user is not asked whether to let the command reach that host.